**Q: I see a "Claude Code in terminals and IDEs" column on the Desktop usage page. So terminal usage is counted in the token totals, right?**

It isn't. In a Claude Desktop third-party (Desktop 3P) deployment, the session and token counts on the **Desktop usage** page don't include Claude Code outside Claude Desktop. They cover the app's Claude and Code tabs, and the page labels the Code tab **Claude Code**.

The **Claude Code in terminals and IDEs** column of the **Team** table holds something else: records of Claude Code in a terminal, an IDE, or a script downloading your organization's settings. Members who can open the page see these records in that column and in the table's CSV file.